**`disable-model-invocation` and `skillOverrides` in Claude Code**

`disable-model-invocation: true` is an option for Claude Code skills that you invoke manually. Claude normally sees skill descriptions at session start, and this option keeps a skill's description out of context until you need it:

```yaml
disable-model-invocation: true
```

`skillOverrides` is its counterpart for skills you didn't write. It does the same thing from Claude Code's settings.